A solo founder, Diego, worries that a reviewer might notice an unrelated hole while checking his fix, mention it somewhere in the middle of a long write-up, and leave him unaware of it.

The Claude Security plugin for Claude Code addresses this in its patch review brief. The reviewer's reply ends with numbered attack-path lines and a count:

```
1 | <kind> | <the request and the code it reaches>
PATHS: <how many>
```

The brief says, "Only these lines reach the user". Anything described only in the body of the reply would therefore never get to Diego. For that reason, the brief requires that each concrete attack path the reply tells of has its own line. This includes a path of kind `set_aside`, meaning one that is pre-existing and unrelated to the finding being patched, even though such a path is not an objection to the patch.